`could not reach the Remote Control server for about 30 minutes` is a disconnect message in Claude Code. It appears in an interactive Remote Control session, the kind that links one local Claude Code instance to claude.ai/code or the Claude mobile app, when presence heartbeats have been failing. To reconnect, run this command in the session:

```text
/remote-control
```